Hold back an MCP tunnel release in Claude Enterprise if even one of its artifacts fails to verify. The chart might pass while `tunnel-client` doesn't, for example, and the release still must not be deployed. Once the chart, `tunnel-gateway`, and `tunnel-client` have all passed, deploy by the digests that you checked, and copy the release to a private registry if you want to use one. The test that settles it is cosign verification of signature and provenance.